A water utility's analytics group wants monthly usage summaries checked against fixed criteria and redone when they fall short. Its developer has sketched three separate integrations, since the group has not chosen between Anthropic, AWS and Google Cloud.

The outcomes feature covers the checking and redoing, and the way in is the same API in each case. On the Claude API, Claude Platform on AWS and Claude Models on Google Cloud (Anthropic managed), outcomes are reached through the Managed Agents API, listed as beta with support for all models. The `managed-agents-2026-04-01` beta header is required. The developer starts an outcome by sending this event to a Managed Agents session:

```json
{
  "type": "user.define_outcome",
  "description": "Write the monthly water usage summary",
  "rubric": { "type": "file", "file_id": "file_01..." },
  "max_iterations": 5
}
```

The rubric, a markdown document of criteria, is required.